**Bloomberg's use of Skillfully in campus recruiting**

Bloomberg is among the employers that use Skillfully, a Claude-powered job simulation platform, for campus recruiting at HBCUs (historically Black colleges and universities) and other diverse institutions. Candidates get access to job simulations before recruiting events take place. This lets students experience potential roles firsthand and receive constructive feedback, according to Anthropic's case study of Skillfully, which says the approach helps surface talent that resume screening might miss.